**Briefing: reading the Light connector's tool list**

*Subject.* Light, by the description in its Claude marketplace listing, is the finance platform for a company's spend, bills, cards and accounting. The listing has two parts worth separating: a plain-language list of things a user can ask Claude to do once the connector is connected, and a list of tool names given without individual descriptions.

*Names that echo a stated capability.* Some tools line up by name with a capability in the plain-language list.

- The listing says a user can ask Claude to search the chart of accounts and tax codes, and `search_accounts` appears among the tools. A separate capability is running and editing financial reports scoped to the user's company.
- Finding team members and seeing pending approvals is another stated capability. The tools `get_user_details` and `approve_task` are both listed.

*Names beyond the finance records.* The remaining group can be sorted by the nouns in the names.

- Files and documents: `attach_files`, `list_documents`, `read_documents`
- Skills: `load_skill`, `delete_user_skill`, `delete_system_skill`
- Support: `create_support_ticket`
- Batch operations: `get_batch_operation_status`
- Search: `google_search`

*Points to remember.* The skill tools number three, with one for loading and two for deleting, and the two delete tools are distinguished by the words "user" and "system." The document tools come as a pair, one beginning with "list" and the other with "read."